Should recovery code simplify its request every time a retry with a refusal's credit token fails? No. When the Claude API answers with a 529 error saying that redemption is temporarily unavailable, the token is kept and the SDK does the retrying, so the application has no reason to move to a simpler request. Moving on is reserved for a 400 rejection. That split explains why Anthropic's Python example for the fallback credit beta (header `fallback-credit-2026-07-01`) has a single handler, `except anthropic.BadRequestError:`, around each retry on the fallback model.